An accountancy practice pays for a claude.ai Team plan for its staff. Separately, its one developer built a receipt-sorting tool under the company's Claude Console organization. Asked to automate spending reports, she searches the Team plan for an admin credential and finds no way to get one.

The Admin API isn't available to organizations on the claude.ai Team plan, so that search has no result. A company that has a Claude Console organization can use the Admin API with that Console organization, and this practice has one.

She therefore works from the Console side. With a Console Admin API key, or another Admin API credential such as an access token with the `org:admin` scope, she calls the Usage and Cost Analytics API (in beta) for the Console organization's historical token usage and its cost in USD.